**Q: We have lots of customers. Should they all share a single memory store in Claude Managed Agents? I also figured Anthropic would match each store to my user accounts.**

The typical production setup is one store per end user, and the matching is your job. A memory store in Claude Managed Agents (public beta as of April 2026) is a named container for text files, scoped to your workspace. A production deployment usually creates a separate store for each end user and keeps the mapping from its own user IDs to store IDs in its own database. When a customer comes back, your application looks up that customer's store ID and attaches the store to the new session, which gives the agent the notes saved for that person.